**Generating and downloading payments reports with Claude**

Reports on Cashfree data have their own set of tools for Claude. Generation is covered by two names, `generate_recon_report` and `generate_summary_report`. A status check goes by `get_report_status`, and the download step by `download_report`. The Claude marketplace shows these four reporting tools as part of the Cashfree connector, which links Claude with Cashfree.